**Q: What is Nova, the thing Power Digital built? I saw it mentioned in an Anthropic piece on Claude Marketplace and had never heard of it.**

Nova is a platform that Power Digital, a marketing agency, builds for its own teams and for its clients. Clients connect their data through it, and it runs on Snowflake, the data platform Power Digital uses to store and analyze that data. According to Anthropic's September 23, 2026 article on Claude Marketplace, Nova powers three kinds of work: reporting, in-house tools, and models that improve marketing performance.